**`updated_at`: list results versus direct retrieval**

`updated_at` has different precision depending on the Compliance API endpoint. In the list of local sessions (Claude Enterprise sessions on users' machines), it is a lower bound: for a session still active at a page boundary or at the upper end of a `created_at` window, it can momentarily trail the true last activity. Retrieving a single session, or its messages, always reflects the exact latest retained call. That makes a periodic reconciliation pass over an older window more thorough than widening the overlap between polls.